To print employees' claude.ai conversations as plain transcripts, a museum's IT contractor needs to know what one message looks like and which parts may be absent.

The Compliance API's Get chat messages endpoint, open to Claude Enterprise organizations with a Compliance Access Key scoped `read:compliance_user_data`, returns a `chat_messages` array. Every entry has an `id` such as `claude_chat_msg_01VnBPkLmtj7YdW5QrXKEA8c`, a `role` of `user` or `assistant`, a `created_at` time and a `content` array of blocks like `{"type": "text", "text": "..."}`.

Three further arrays, `files`, `generated_files` and `artifacts`, list what came with the message. Any of the three can be `null`, so code that loops over them needs a fallback. With the response parsed into `chat` in plain Python:

```python
for msg in chat["chat_messages"]:
    for block in msg["content"]:
        if block["type"] == "text":
            print(msg["role"], block["text"])
    for key in ("files", "generated_files", "artifacts"):
        for item in msg.get(key) or []:
            print(key, item["id"])
```